**Q: A few executives at my company are uneasy about all the monitoring that comes with frontier models. What has Uber's CISO said to leaders in that position?**

In an Anthropic interview published October 13, 2026, Philip Martin, Uber's Chief Information Security Officer (CISO), addressed hesitant leaders directly. "AI adoption is a business imperative," he said, adding that it is coming "whether we want it or not" and will bring real benefits to businesses and people around the world. He paired that with a warning. In his view there is also real potential for harm, and the stakes rise as models get more capable and take on more complex, autonomous work. Martin went on to compare the monitoring to the insider threat programs that companies already run for their own people.